**Response times on our Claude Fable 5.1 endpoint are over budget. What do I change first, and how do I know it's safe?**

Change the effort level. On Claude Fable 5.1, effort is the primary control for balancing intelligence against latency and cost, and it defaults to `high`. When a task costs more time or money than it warrants, try `medium` or `low`. Your own evals supply the safety check: step down only where they show that quality holds. As a reference point, Claude Fable 5.1 at `medium` roughly matches Claude Fable 5's results at lower cost. If the workload depends on search or retrieval tools, note that the model calls them less often at `low`.